**Q: My agent thinks at length and pokes at lots of tools before it answers. The final replies are short enough, but all that deliberation costs me. Which setting deals with it?**

On the Claude API, the lever for that is effort. Use it when you want Claude to spend fewer tokens reasoning, which means shorter thinking blocks and fewer exploratory tool calls.

Lowering `max_tokens` is the wrong tool here. That parameter is a hard ceiling that the model never sees, so hitting it cuts the response off mid-thought with `stop_reason="max_tokens"`. Specifying an output format in the prompt addresses a different goal, which is the length of the visible response. Since your visible replies are already fine, effort is the control that matches your problem.